# Review: a gateway plan for Claude Tag Federated agent access

A teammate drafted these planning notes for a gateway, the host to which Claude Tag sends requests with an identity token.

```text
Address candidates:
  gateway.example.com/claude
  gateway.example.com:8443
  203.0.113.10
  claude_gateway.example.com
Allowed websites: *.example.com
Verifier: accept several signing algorithms
Verifier: reject tokens with unknown claims
Verifier: reject any jti seen before
```

**Address candidates.** None of the four is accepted. The address is an HTTPS host name only, so the first fails on its path and the second on its port; a query or trailing slash would fail too. The console rejects IP addresses, which removes the third. The fourth has an underscore, and only letters, numbers, hyphens and dots are allowed, with a domain and at most 253 characters (current behavior, may change). Use `gateway.example.com`. Private-network names, Anthropic-owned hosts and cloud providers' token-exchange hosts are also rejected with a stated reason, and the connection check refuses a name that resolves to a private address.

**Allowed websites.** Drop the wildcard. This setting equals the gateway's host, the single host that receives the token, and it can't be widened.

**Algorithms.** Tokens are signed with ES256 only, so the other algorithms are unnecessary.

**Unknown claims.** Reverse this rule. Verifiers must ignore claims they don't recognize.

**Repeated `jti`.** This rule would reject legitimate traffic. Claude reuses one token for a session's requests to the same gateway for about five minutes, half its lifetime, or until the gateway returns 401 for it (current behavior, may change). Busy sessions can use many tokens at once, so expect both repeated and new `jti` values.